**Sometimes I need the Claude token count for a short snippet, and sometimes for an entire document on disk. Are those two different API features?**

One endpoint covers both. The Claude API's `count_tokens` endpoint counts the text you place in the `content` of a `user` message inside `messages`. For a snippet, that text is your string. For a document, you read the file and pass its contents. The answer is the response's `input_tokens` value either way. Here it is in the Python SDK:

```python
from anthropic import Anthropic

client = Anthropic()
for text in ["A short snippet.", open("CLAUDE.md").read()]:
    resp = client.messages.count_tokens(
        model="claude-opus-5-6",
        messages=[{"role": "user", "content": text}],
    )
    print(resp.input_tokens)
```

Counts are model-specific, so swap in the model ID you will run inference on.